A code, a `state` value and an `iss` value arrive together once the user has logged in to Claude and approved your app. They travel on a redirect from `auth.claude.com` to the browser, which delivers them to your back end:

```text
https://app.example.com/claude/callback?code=AUTH_CODE&iss=https%3A%2F%2Fidentity.anthropic.com%2Fusers&state=RANDOM_STATE
```

Do not forward the code yet. First confirm `state` (the random value you saved earlier) and `iss` (the issuer). That confirmation is Step 2 in Sign in with Claude, a beta on Claude Platform, and sending the code onward is Step 3.